**Steering workflow runs by instruction**

In Claude Managed Agents (beta, header `managed-agents-2026-04-01`), a workflow is a program that the agent writes to run many agents in phases and combine what they return. The server executes it in the background as a workflow run. The `workflows` setting belongs to the `multiagent_20261001` type, which Amazon Bedrock does not offer.

Enabling `workflows` grants a capability and nothing more. Whether a given task becomes a run, and when, is the agent's determination. A developer influences it through the system prompt, or by asking for a run in the `user.message` that describes the work. The session itself is created as it would be for any agent.

A good instruction draws a line between domain tasks that call for a run and small tasks that the agent should handle alone:

```text
You review contracts. When you're asked to review more than a few contracts, start a workflow run that reads them in parallel and combines the findings. Review one or two contracts yourself, without a run.
```

The line matters for cost, since every agent in a run uses tokens.

Instructions can also shape the inside of a run:

- **Splitting:** assign one agent per contract, have a second agent review every contract, and redo and re-review whatever fails.
- **Failure:** one failed agent must not fail the run, and its contract is listed as not covered.
- **Time:** "Give the run a one-hour time limit."
- **Planning:** the agent describes the phases and how many agents each one runs, then waits for a go-ahead.

The planning instruction has a limit. No approval step exists before a run starts, so the platform does nothing to enforce the wait.